`sh -s X.Y.Z` is the ending that pins a version when the Anthropic CLI (`ant`) is installed with its script on Linux, WSL or macOS. Replace `X.Y.Z` with the release wanted:

```sh
curl -fsSL https://platform.claude.com/install/ant.sh | sh -s X.Y.Z
```

With a plain `sh` at the end of the pipe, the script fetches the latest release. That form therefore serves for upgrades too: running it a second time moves an existing `ant` to the newest version.